**Q: I keep seeing the word "mods" around Claude Code. What is a mod, exactly?**

In the anthropics/claude-code-playground GitHub repository, a Claude Code mod is a plugin that includes a hooks module. That module gives the plugin two abilities: it can change what Claude Code does, and it can draw its own user interface. A pane with buttons is one example of such UI, and a line above the prompt is another. The repository's mods show both abilities. `blast-radius` changes behavior by holding a risky shell command and offering Proceed and Cancel buttons, while `token-weather` draws a live forecast of the context window above the prompt.